# Review checklist for a Python MCP tool

A reviewer can check a new MCP (Model Context Protocol) tool against six questions drawn from the Python MCP Server Implementation Guide. Anthropic ships that guide as a reference file of the mcp-builder skill in the anthropics/skills repository.

1. **Can the caller pick an output format?** The recommended design is `class ResponseFormat(str, Enum)` with the members `MARKDOWN = "markdown"` and `JSON = "json"`. The Pydantic input model carries a `response_format` field whose default is `ResponseFormat.MARKDOWN`. Markdown serves human readers and JSON serves programs.

2. **Is the Markdown easy to read?** Look for headers, lists and logical grouping of related information. An epoch timestamp should have become something like "2024-01-15 10:30:00 UTC", and a user should appear as "@john.doe (U123456)", with the ID in parentheses. Verbose metadata should be gone, so one profile image URL replaces the full set of sizes.

3. **Do errors share one format?** Messages should be clear and actionable. The guide's example routes exceptions through a single helper, `_handle_api_error(e: Exception) -> str`, whose strings all start with "Error:".

4. **Does anything block?** Network requests and I/O always use async/await. The good pattern is an `async def` function with `async with httpx.AsyncClient() as client` and `await client.get(...)`. A synchronous `requests.get(...)` call blocks and is labeled bad.

5. **Are signatures typed?** Type hints belong throughout the code, using `from typing import Optional, List, Dict, Any`. A model signature is `async def get_user(user_id: str) -> Dict[str, Any]`.

6. **Is the docstring complete?** Every tool must have a comprehensive one with explicit type information. The sample for `search_users` opens with a summary that includes what the tool does NOT do, then has Args, Returns, Examples and Error Handling sections.